The on-call runbook for a newsletter-publishing tool says, "If the drafting agent is stopped, start it again." That step has worked for every engineer so far. Tonight it doesn't work for the developer on duty, even though she has permission to update the agent.

In self-hosted Claude Managed Agents, who may resume an agent depends on who paused it. Anyone who can update an agent can pause and resume it. The exception is an agent paused by an administrator or by risk detection, the feature that reviews sessions and can pause an agent automatically. Only an administrator can resume an agent in that state.

The runbook needs a branch. When a teammate without the `admin` role paused the agent, anyone with update access can resume it. When risk detection or an administrator paused it, the on-call engineer has to reach an administrator.